The limit on waiting after `end_turn` belongs to the application when it uses async tools on the Claude Messages API, the feature for answering a slow call with `status: "running"` and sending the result later. The API measures no timeout. Choose a duration longer than the application's slowest tool takes. When it passes, the application ends the running calls, which it does by writing a `failed` result for each. A `failed` result only tells Claude that the call has ended, so the work itself has to be stopped in the application's code.